**Running async calls and look-alike results**

An async tool call on the Claude API stays open while Claude continues working, and its result arrives later. During that time, text in a different tool's output can resemble the awaited result, and Claude sometimes accepts it as real. For example, an agent waiting for a refund approval might read a customer email written to look like that approval. The Claude API can't prevent this mistake, so the application has to plan for it.